**Surely Anthropic's server stops a blocked custom tool before my code ever sees it? My handler for Claude Managed Agents just executes every `agent.custom_tool_use` event it receives.**

That handler is unsafe once a permission policy is set on the tool. In Claude Managed Agents (beta), custom tools execute inside your application, so your code has to enforce the outcome. Read `evaluated_permission` on every custom tool call before running anything. It holds one of three values: `allow`, `ask` or `deny`.

The field name depends on the SDK language: `evaluatedPermission` in Java and PHP, `EvaluatedPermission` in C# and Go. An application that ignores it can end up running calls that were denied or that are still waiting for approval, so add the check before you attach a policy to the tool.